`gcloud config get-value project` shows the Google Cloud project that the gcloud CLI is currently using.

```bash
gcloud config get-value project
```

It's useful while preparing to call Claude Models on Google Cloud (Anthropic managed), because several setup steps take a project ID in place of the placeholder `my-project-id`. Examples are granting `roles/claude.user` on the project and setting the `ANTHROPIC_GOOGLE_CLOUD_PROJECT` environment variable.